A link-checking agent for a university library's website, running on `claude-opus-5-6`, opens every citation in a fresh tab and never closes one. Some of those pages have enormous query strings or tab characters in their titles.

The API caps what the browser use tool (`browser_toolset_20260801`) accepts in `browser_state`, the block where the application reports open tabs:

- A block lists no more than 100 tabs and 200 state changes.
- Each `tab_id`, `title`, and `url` is limited to 4,096 characters.
- A `tab_id` must be non-empty.
- None of the three may contain control characters (newlines included) or Unicode line or paragraph separators.

The executor should check values against these limits before sending them. Passing the checks doesn't make a value safe, though. Titles and URLs are page-supplied text that Claude reads, and these limits are a minimum, not a defense against prompt injection.